**Q: So Page 1 of a report built with the initiating-coverage skill is just the executive summary, yes?**

No. The initiating-coverage skill's report template, in the equity-research plugin of Anthropic's anthropics/financial-services repository, states that "Page 1 is NOT a traditional executive summary." It describes the page as an Investment Update with a specific institutional format used by professional equity research firms, and its structural notes say the page is an "Investment Update" or "Company Update" page, not "Executive Summary".

The template also ranks this page above all others in the initiation report, heading it "PAGE 1: INVESTMENT UPDATE (MOST IMPORTANT PAGE)". The format it prescribes includes a rating box, a stock price performance chart, 3-4 detailed bullets and a table of financial and valuation metrics.